**Q: Gleap inbox is overflowing. What can Claude's Gleap plugin do to sort it?**

Sorting the queue is the job of `triage-inbox`, one of two skills in the Gleap plugin on the Claude marketplace. The listing describes three things that the skill does with the Gleap support inbox. It finds what needs attention now, it groups those items by theme, and it proposes an assignment and a priority for each ticket. The assignments and priorities are described as proposals. The skill is intended for requests such as asking Claude to triage or to review the queue. Writing answers to individual tickets is handled by the plugin's other skill, `draft-support-reply`.